Planning to leave no Claude key reachable from a `limited` cloud sandbox means scheduling two pieces of work. In the Claude Managed Agents beta, the first piece deletes API keys owned by other organizations; that is what the migration steps do, and calls slated to fail should move before December 14, 2026. Keys belonging to the organization that runs the session, and to organizations it trusts, survive that pass. They are handled in a second, separate job: removing the session organization's keys, which also covers trusted organizations' keys and keys held in a vault.